**We're adding Zoom Phone to an integration that already calls other Zoom APIs. I've been told I can't just reuse my existing rate-limit assumptions for it. Is that so?**

That's right. The Zoom plugin's `build-zoom-rest-api-app` skill notes that Zoom Phone has separate rate limits, so they need their own consideration when you integrate the Zoom Phone API. For this use case the skill points to two of its files: `references/phone.md` for the Phone API endpoints, and `concepts/rate-limiting-strategy.md` for the separate Phone rate limits. Review the Phone limits there before carrying over throttling settings that you tuned for other parts of the Zoom REST API.